The `ask` branch of a Claude Managed Agents (beta) event loop answers paused tool calls. When the TypeScript SDK's session tool runner (`client.beta.sessions.events.toolRunner`) is in use, that branch covers custom tools too. The loop only confirms, and the runner does the execution.

```typescript
case "agent.custom_tool_use":
case "agent.tool_use":
case "agent.mcp_tool_use":
  if (event.evaluated_permission === "ask") {
    await client.beta.sessions.events.send(session.id, {
      events: [{
        type: "user.tool_confirmation",
        tool_use_id: event.id,
        result: (await approve(event)) ? "allow" : "deny",
      }],
    });
  }
  break;
```

`approve()` is your own function, and it should deny when nobody is watching the run.